**Q: I'm about to start the prompt engineering lessons in Claude Academy's Bedrock course. Is it all theory, or do we actually build something?**

You build something. The "Claude with Amazon Bedrock" course teaches prompt engineering through a practical worked example: a prompt that generates one-day meal plans for athletes. The prompt takes four pieces of information about each athlete, namely height, weight, physical goals and dietary restrictions.

To test that prompt, the course uses an improved version of the evaluation pipeline from its earlier modules, found in the notebook 001_prompting.ipynb. You start with a simple meal plan prompt, evaluate it with that pipeline, and then refine it by applying prompt engineering techniques and evaluating again.